Ingrid's client has one protocol version string written into it, and she has just been asked to connect it to a vendor's server without knowing whether the two match. She would like the server to tell her what it accepts.

The Model Context Protocol (MCP) specification version 2026-07-28 puts that answer in the `DiscoverResult`, the result a server returns to a `server/discover` request. Its `supportedVersions` field is the list of protocol versions the server can work with:

```json
{
  "supportedVersions": ["2026-07-28"]
}
```

The client should pick one entry from this list and use it on the requests that follow. With the result above, Ingrid's client selects `2026-07-28`, the only version offered. Requesting a version the server doesn't support leads to `UnsupportedProtocolVersionError`.